`tools` and `mcp_servers` are the only agent-configuration fields that can change once a session exists in Claude Managed Agents (beta). The fields `model`, `system` and `skills` cannot be edited afterwards. A session that needs values for those three that differ from the agent's must set them at create time with `agent_with_overrides`, as in this Python call:

```python
session = client.beta.sessions.create(
    agent={
        "type": "agent_with_overrides",
        "id": agent.id,
        "model": "claude-opus-5-6",
        "system": None,
    },
    environment_id=environment_id,
)
```